The operations director of a logistics firm has two needs: someone to buy Anthropic's AI from, and someone to help her team get it running. She is unsure whether that means hiring one company or two.

The Claude Partner Network distinguishes two roles. Resellers sell Claude to their customers and hold the commercial relationship. Services partners help customers deploy Claude and build with it. The first role covers her purchasing question and the second covers her implementation question.

According to Anthropic, many partners do both, so a single firm may be able to meet both needs. Because that holds for many partners and is not stated for all of them, the director should ask each candidate whether it acts as a reseller, a services partner, or both. Anthropic's reseller program launched in Japan and Korea with nine initial partners.